Claude Code transcripts and prompt history, sessions in Claude Desktop's Code tab, and local Cowork tasks can be erased for good from a developer's computer after sitting idle for 30 days, or for whatever cleanup period the developer or administrator chose. The erasing may start just minutes after the app is next opened, which is why backups should happen before managed settings are deployed. This cleanup can begin once the organization's HIPAA configuration, either the unified or the earlier one, has been applied.